At 15:20 UTC, an engineer wants the newest Claude token counts that the platform can give. The beta analytics endpoints typically take up to 4 hours to receive data, so an older report is the better fit: its lag is about 30 minutes. Hourly buckets won't include 15:00 to 16:00 yet, since a bucket shows up only after it closes, and daily buckets would end at the previous UTC midnight. The call to make is the Admin API's legacy `GET /v1/organizations/usage_report/messages` with `bucket_width=1m` or `bucket_width=1h`, which Claude Platform on AWS doesn't offer.